**We want to count every tool call the server blocks under `auto` in Claude Managed Agents. Is watching the session-level stream enough?**

Not when subagents are involved. If the server denies a subagent's call under the `auto` policy, nothing is cross-posted to the primary thread. The event and its error tool result appear only on that subagent's own stream at `/v1/sessions/{session_id}/threads/{thread_id}/stream`. The subagent also keeps running after the denial, so don't expect it to stop. In Python, with the beta API, you open that stream like this:

```python
with client.beta.sessions.threads.events.stream(
    thread.id,
    session_id=session.id,
) as stream:
    for event in stream:
        print(event.type)
```

A thread's stream doesn't replay earlier events, so list the thread's events to see past activity.